The `update` skill of Anthropic's productivity plugin (anthropics/knowledge-work-plugins) opens with a step called "Load Current State." It instructs Claude to read `TASKS.md`, the plugin's markdown task list, and the `memory/` directory. If they don't exist, Claude is told to suggest that the user first run the command that initializes tasks and memory:

```bash
/productivity:start
```